To give the Zoom Contact Center iOS SDK a cache location, a user name and a domain, the example code in the partner-built Zoom plugin fills in one object and hands it to the SDK's shared interface. The cache location is the first path returned for the documents directory in the user domain, and the sample domain value is `.US01`:

```swift
let context = ZoomCCContext()
context.cacheFolder = NSSearchPathForDirectoriesInDomains(.documentDirectory, .userDomainMask, true).first!
context.userName = userName
context.domainType = .US01
```

The handoff is the line `ZoomCCInterface.sharedInstance().context = context`, and the object that carries these settings is a `ZoomCCContext`.